"Azure is done. What do I still have to create on Anthropic's end?" The question comes from the developer of a cinema's subtitle-proofreading tool, whose pods on Azure Kubernetes Service (AKS) already obtain Microsoft Entra tokens.

Workload Identity Federation with Entra Workload Identity needs three Anthropic resources:

- **Federation issuer:** the record of the Entra tenant's issuer URL.
- **Service account:** the target that the rule points to.
- **Federation rule:** the match against the Entra token's claims.

To make them in the Claude Console, open the Workload identity page (`platform.claude.com/keys/workload-identity`), click **Connect workload**, and pick the **Microsoft Entra** tile. The wizard steps through the issuer, the service account and the rule, and creates each one. The same values can be sent to the Admin API instead. The developer needs permission in the Anthropic organization to create service accounts, federation issuers and federation rules.